**How `output_config.format` divides a response between thinking and JSON**

`output_config.format` restricts the text block of a Claude API response to JSON, with no surrounding explanation. The field works when `thinking` is on. The two kinds of content then take separate jobs: thinking is the place where Claude works out the answer, and the text block carries the JSON alone. A developer doesn't have to turn thinking off to use the field.